Twelve tools are available to Claude once it is connected to a Planday account. Six of their names begin with `list_`: `list_absence_accounts`, `list_absence_policies`, `list_departments`, `list_employees`, `list_shifts` and `list_working_time_rules`. The other six are `approve_shift_swap`, `assign_shift`, `create_draft_shift`, `get_working_time_rule`, `profile` and `publish_draft_shifts`. This set makes up the tool list of Planday, the early-access scheduling integration in the Claude marketplace.